To authenticate, the Zoom chatbot in the partner-built Zoom plugin's example (a Claude plugin in anthropics/knowledge-work-plugins) exchanges its client ID and client secret for an access token. It sends a POST to https://zoom.us/oauth/token with the body `grant_type=client_credentials`, the Content-Type `application/x-www-form-urlencoded`, and an `Authorization: Basic` header holding the base64 form of `client_id:client_secret`. The token is then read from the JSON reply:

```javascript
const data = await response.json();
return data.access_token;
```

This OAuth client_credentials exchange is implemented by `getChatbotToken()`.